Three rounds of prompt edits have not fixed a supply planning tool. It asks Claude Opus 4.8, running at `medium` effort, to untangle conflicting delivery schedules, and the answers skip steps. The developer keeps adding sentences that urge the model to be thorough.

The recommended change is to the setting. Effort is the parameter that trades token spend against intelligence, and when Claude Opus 4.8 reasons shallowly on complex problems, the fix is to raise it to `high` or `xhigh` instead of prompting around the symptom. The same order applies to hard workloads that show under-thinking at `medium`: raising effort is the first lever. Prompting directly for deeper thought still has a place, as a means of finer control. The developer should move the scheduling task to `high` or `xhigh` and review the results before editing the prompt again.